After rotating his collector's token, a DevOps contractor pastes the new value into the configuration and runs a plan. Terraform doesn't notice that the value is different.

The token sits in a write-only argument. In the Anthropic Terraform provider, write-only arguments such as `headers_wo` on `anthropic_beta_telemetry_destination` are never stored in Terraform state or shown in plan output. Since Terraform never stores the value, it cannot see when the value changes.

Each such argument has a `_wo_version` companion, and sending a new value requires changing that companion too. For `headers_wo`, the companion is `headers_wo_version`, so he moves it from 1 to 2 along with the new token:

```terraform
headers_wo         = { authorization = var.collector_auth }
headers_wo_version = 2
```

Setting a write-only argument at all needs Terraform 1.11 or later.